**Does `"allow"` mean the same thing for custom tools as for built-in ones like `bash`?**

It doesn't. Custom tools in Claude Managed Agents are executed by your application, so `evaluated_permission: "allow"` on an `agent.custom_tool_use` event means that the call is yours to run, not that it already ran. For a built-in tool on an `agent.tool_use` event, `"allow"` under `always_allow` or `auto` means that the call ran.

The flow for a custom tool has three steps. The agent emits `agent.custom_tool_use`, you read its `evaluated_permission`, and if the call is allowed you run the tool and send back a `user.custom_tool_result` event. Note that `evaluated_permission` is absent on some `agent.custom_tool_use` events, so your handler can't assume the field is there.